**Wasn't `/code-review` in Claude Code originally the `/simplify` command under another name?**

Yes, though the behavior changed along with the name. Claude Code 2.1.147 renamed `/simplify` to `/code-review` and removed the old cleanup-and-fix behavior in that release. The renamed command reported correctness bugs, at an effort level that you choose, for example:

```
/code-review high
```

Passing `--comment` made it post its findings as inline comments on a GitHub pull request. The `/simplify` name was back by 2.1.152, where it invoked `/code-review --fix`.